**Q: I assume that after enabling the Ruby LSP plugin I have to learn special commands before Claude Code will use it. Where's the command list?**

Special commands aren't how its Claude marketplace listing describes using it. Once the Ruby LSP plugin is enabled, Claude Code automatically gains Ruby code intelligence, and you ask for things in natural language. The listing gives four sample requests:

- "go to the definition of this method"
- "what does this class do"
- "find all references to UserController"
- "rename the Invoice module across the project"

Before that, you need to install the plugin, have Ruby 3.0+ available in your environment, and install the language server with `gem install ruby-lsp` or by adding `gem 'ruby-lsp'` to your Gemfile.